**`/install-slack-app` and `/mobile` in Claude Code**

`/install-slack-app` installs the Claude Slack app. Claude Code opens a browser, where you complete the OAuth flow. `/mobile` shows a QR code for downloading the Claude mobile app, and it has two aliases, `/ios` and `/android`. Both commands are typed at the start of a message inside a Claude Code session.